**Where a permission decision goes in Python Agent SDK hook output**

When a hook callback in `claude-agent-sdk` answers a `PermissionRequest` event with event-specific output, it must include a dictionary under `decision` inside `hookSpecificOutput`. This nested key differs from the top-level `decision` of `SyncHookJSONOutput`, which is optional and accepts only `"block"`. There is no place for `additionalContext` in this event's output. The type is `PermissionRequestHookSpecificOutput`.

```python
# in PermissionRequestHookSpecificOutput (required)
decision: dict[str, Any]

# in SyncHookJSONOutput (optional)
decision: NotRequired[Literal["block"]]
```